# Decision Guide: Changing or Removing Contact Center Objects

Use this guide when a Zoom integration modifies or deletes Contact Center queues, inboxes or business hours. Every mapping comes from the Zoom plugin's granular OAuth scopes reference in `anthropics/knowledge-work-plugins`, a file that lists the OAuth scope for each Zoom API endpoint.

**Is the queue itself being edited?** Choose `contact_center:update:queue:admin`. It applies to updating a queue, updating its interrupt settings and assigning a menu based interrupt.

**Is a queue or part of its configuration going away?** Choose `contact_center:delete:queue:admin`. Four endpoints share it: deleting a queue, batch deleting queues, deleting a queue's interrupt menu configuration and deleting an attendee from a scheduled callback event.

**Is the queue's staffing changing?** Agents have their own resource. `contact_center:write:queue_agent:admin` assigns them, `contact_center:update:queue_agent:admin` updates one, `contact_center:delete:queue_agent:admin` unassigns one and `contact_center:read:list_queue_agents:admin` lists them. Teams join through `contact_center:write:queue_team:admin` and leave, singly or several at once, through `contact_center:delete:queue_team:admin`.

**Is the target an inbox?** Editing the inbox or an inbox email notification takes `contact_center:update:inbox:admin`, and deleting inboxes takes `contact_center:delete:inbox:admin`. To look first, list inboxes with `contact_center:read:list_inboxes:admin`, or get one inbox or its email notification list with `contact_center:read:inbox:admin`. A new inbox needs `contact_center:write:inbox:admin`.

**Are business hours affected?** The resource for create, get, update and delete is `business_hour`, giving `contact_center:update:business_hour:admin` and `contact_center:delete:business_hour:admin` for changes. Their list uses `contact_center:read:list_business_hours:admin`, their queues `contact_center:read:business_hours_queue:admin` and their flows `contact_center:read:business_hours_flow:admin`.